Among the models listed for async tools in Claude Managed Agents, all but one carry a version number of 5 or higher. A developer who wants a 4.x model for this beta feature, which lets a conversation continue during slow tool calls, has a single option. It appears on the lists for Claude Platform on AWS, the Claude API, and Claude Models on Google Cloud (Anthropic managed), and it is Claude Opus 4.8.